Each support ticket became more expensive when Anthropic ran prompts built for Claude Opus 4.8 on Claude Opus 5, and the answers were no more accurate. A second pass in the same support-desk evaluation beat that unaudited result on price and raised accuracy by more than noise could explain. What changed between the passes was the prompt audit, available in Claude Code as `/claude-api prompt-audit`, which reports what was written for a different model.